**Q: Thin CourtListener results in the legal-clinic research-start skill. What are my options?**

The research-start skill, from the legal-clinic plugin in Anthropic's claude-for-legal repository, tells Claude to report how many results the tool returned, note that coverage appears thin for the rule, and ask which of four paths you want:

1. Broaden the search query.
2. Try a different research tool.
3. Search the web. Those results are tagged `[web search — verify]` and should be checked against a primary source before you rely on them.
4. Stop and flag the gap for your supervisor.

The same applies to thin results from Westlaw. Whether to accept lower-confidence sources is a decision for the supervising attorney.